The AWS CLI is an optional prerequisite for Claude in Amazon Bedrock, the Messages API on the `bedrock-mantle` endpoint. Installing and configuring it serves credential management, and you can begin without it. The item you cannot skip is an AWS account in which Amazon Bedrock model access has been enabled for each Claude model that you intend to use.